**`mcp-publisher login http` and local tests**

`mcp-publisher login http` causes the official MCP Registry, a service in preview, to fetch `/.well-known/mcp-registry-auth` from its own infrastructure on Google Cloud. Your machine does not make that fetch, so a local request that succeeds does not establish that the Registry can reach the endpoint. A WAF or bot-management rule, a geo-block, or an IP allowlist that excludes Google Cloud ranges can stop the Registry while letting you through. Login then fails with `token exchange failed with status 401`, even though other clients receive the file correctly.